**Q: I logged out of my `work` profile last week. I assumed `ant --profile work models list` would fall back to my exported API key, but it fails. Why?**

There's no fallback in that case. With the latest version of `ant`, Claude API requests fail when `--profile` names a signed-out profile that holds no federation settings (the configuration used for Workload Identity Federation). Your exported key doesn't help, because `--profile` makes requests ignore `ANTHROPIC_API_KEY`. The rule applies unless you pipe a key or token to the command.

To use the profile again, sign back in:

```bash
ant auth login --profile work
```

That sign-in also makes `work` the active profile.